# Code review: a `frame-ancestors` header for a site embedded in an MCP App

A team wants its dashboard to load in an `<iframe>` inside the view of its MCP App in Claude. A view is one rendered instance of the app's UI. The dashboard restricts which pages can frame it, and the pull request proposes this response header:

```text
Content-Security-Policy: frame-ancestors https://*.claudemcpcontent.com
```

**Comment 1: `https://claude.ai` is missing.** The directive has to allow two origins, `https://claude.ai` and the connector's sandbox host. Browsers check `frame-ancestors` against every frame above the site, so leaving out either one stops the dashboard from loading.

**Comment 2: the wildcard is too broad.** The sandbox host, which serves the view, is a subdomain of `claudemcpcontent.com`. With `https://*.claudemcpcontent.com` in the header, the MCP Apps of other connectors could frame the dashboard. Name only the exact host.

**Comment 3: the MCP server doesn't set `ui.domain`.** Without that field on the view's `ui://` resource, the sandbox host changes between conversations, and no single exact host can be listed. Set `ui.domain` on the server first, next to `csp` and `permissions` in `_meta.ui` on the content item that `resources/read` returns.

The revised header has this shape, with the team's own sandbox host in place of `c3d80a4ed901ee05b21755a88273b4a4.claudemcpcontent.com`:

```text
Content-Security-Policy: frame-ancestors https://c3d80a4ed901ee05b21755a88273b4a4.claudemcpcontent.com https://claude.ai
```

**Note for the author.** The header is one of two conditions. The dashboard can render once the `frameDomains` list that Claude reports to the view also covers the dashboard's origin.